**Q: I assumed I'd have to execute every Python snippet Claude generates just to find out whether its syntax is valid. Is that how code-based grading does it?**

The syntax check uses parsing. In code-based grading, where a program scores the format and syntax of Claude's output during a prompt evaluation, the Python validator parses the text to an abstract syntax tree with `ast.parse(text.strip())`:

```python
import ast

def validate_python(text):
    try:
        ast.parse(text.strip())
        return 10
    except SyntaxError:
        return 0
```

`validate_python` returns 10 when the parse succeeds and 0 when it raises `SyntaxError`. A 10 here means that the output parses as Python. Whether the code addresses the request accurately is the Task Following criterion, which a model grader evaluates.